A developer maintains an internal code review assistant at an organization that already uses the Claude API under zero data retention (ZDR). Reviews involve long reasoning, and she would like the editor panel to show what Claude is looking at. First she wants to know whether that addition is ZDR-eligible.

The feature she needs is thinking titles: brief status lines that stream while Claude thinks, currently in beta. Titles are eligible for ZDR, and the applicable endpoint is `/v1/messages` with `display: "titles"`. The eligibility has one condition attached: restrictions apply to Covered Models, so she should check whether her chosen model is one of them.

To enable titles she streams the Messages API request, sets `thinking.display` to `"titles"`, and sends the `thinking-display-titles-2026-12-01` beta header. ZDR eligibility is separate from HIPAA status, for which titles are not eligible.